Claude API cache diagnostics can compare two requests only if it still holds a fingerprint of the first. That record is typically missing when the prior call did not send the `diagnostics` object, when it ran in another workspace, or when too much time has passed. Opting in on each turn and spacing turns closely addresses the problem. The result says nothing about whether the prompt differed; it arrives as the miss reason type `previous_message_not_found`.